Revenue, earnings per share and margins each need a year-over-year comparison in an earnings update, with quarter-over-quarter figures added only where they are relevant. Below the headline numbers, the report breaks results down by segment, geography or product and analyzes operating measures, for instance customers, ARPU (average revenue per user) and units. These items form the "Metrics & Performance" group of the content checklist in the earnings-analysis skill, which Anthropic publishes in the earnings-reviewer plugin of anthropics/financial-services.